**Running out of Claude Code settings documents**

Unused settings documents count toward a Claude Enterprise organization's document limit for Claude Code managed settings. There are three ways to free room: an owner removes unused documents in claude.ai, a group's settings are deleted, or the default settings are cleared. The last two release a document only when nothing else uses it, and all three stop working if the settings history limit has been reached too. The beta Update Claude Code Managed Settings Configuration endpoint reports the document limit as HTTP 400 with `error.details.error_code` set to `settings_document_limit_exceeded`.